For Claude to read existing notes or write new ones in Apple Notes, it works with the Notes app on the user's own computer. That access comes from a desktop extension, a connector that runs inside the Claude desktop app on a Mac. A person who wants Claude to save a knee-strengthening routine as a note, for example, needs that Mac app along with the extension called "Read and Write Apple Notes".